A hospital's purchasing manager worries that an automated tool will misunderstand his question about supplier agreements and spend its effort reading for the wrong thing. He also has no wish to approve twenty small steps. The Contract Reasoning skill in Anthropic's experimental Claude for Healthcare plugin stops exactly once. It turns the question into a research brief and shows a plan, which covers how it read the question and what it will read, and then it waits for his go. That is his chance to see its interpretation before any work starts. After he confirms, the reading happens silently, with no further pauses. The result arrives in chat in a fixed order: the judgment calls come first, followed by the answer with a quote behind every claim.